**Security review question: does the `auto` policy in Claude Managed Agents make us immune to injected text in tool output?**

No. Under the `auto` permission policy, the server evaluates each tool call against the session's content. It treats tool results, fetched webpages, MCP server responses and messages between session threads as material to assess. They are not instructions for it to follow, and they do not count as your intent as the developer.

The server can still read that content, though, and text in it can influence a decision, even toward allowing a call. A call judged safe runs before any person sees it, and its effects may not be reversible. Put `always_ask` on any tool whose calls a person must review first.